**Q: How big should each piece of work be when I hand it to a Claude Code teammate? I can't tell whether to slice finely or give out whole features.**

Aim for self-contained units that produce a clear deliverable. A function, a test file, or a review is about the right size for a teammate, which is one of the Claude Code instances that a lead session coordinates in an agent team.

Both extremes cause trouble. When tasks are too small, the coordination overhead exceeds the benefit of splitting them up. When tasks are too large, teammates work too long without check-ins, and the risk of wasted effort goes up. Agent teams are experimental and disabled by default; setting `CLAUDE_CODE_EXPERIMENTAL_AGENT_TEAMS=1` enables them.